An expense-report agent is pulling receipts tool call by tool call when the traveler adds, "Leave out the Lisbon dinner." The developer wants that remark worked into the running job, not handled as a new task to switch to.

With the Messages API, hold the remark until the next tool result, then relay it as a mid-conversation system message, a `role: "system"` entry in `messages` placed after that result:

```json
{"role": "system", "content": "The user added: Leave out the Lisbon dinner."}
```

This lets a supported model such as Claude Opus 5.6 fold the new input into the work already under way.

Two models need different placement. On Claude Sonnet 5.5 and Claude Haiku 5.5, the traveler's words go inside the `user` message that carries the tool results, as a `text` block following the last `tool_result`.